After acquiring a competitor, a recipe-scaling tool for bakeries runs two backends: the original calls the Claude API directly, and the inherited one uses Claude in Amazon Bedrock. The developer wants one network rule for both.

A Claude Platform organization's IP allowlist (beta) reaches only the first. It restricts the Claude Console UI; the Messages, Message Batches, Token counting, Models, Files, and Skills endpoints of the Claude API; and the Agents, Sessions, Environments, Vaults, and Memory stores endpoints of Claude Managed Agents. It also covers the Admin API and the Compliance API, with a key that covers only this organization.

It doesn't apply to Claude in Amazon Bedrock, Claude Platform on AWS, Claude Models on Google Cloud, or Claude in Microsoft Foundry. Listing the company's IP ranges restricts the original backend's calls and leaves the inherited backend's Bedrock traffic unchecked by the allowlist.